**No error message is not proof of support**

A self-hosted Claude Managed Agents server can lack a feature and still run without complaint. For that reason, two checks belong ahead of any first choice or later change of backend: confirm that the features your agents use are supported there, and read that provider's documentation for differences by model and region. The backend in question is named by `inference.provider`, which takes `anthropic` for the Claude API, `gateway` for a model gateway of your own (paired with a `format` setting), or one of `bedrock`, `vertex`, and `foundry`.